**Collecting a report's wording wherever it lands in an Inference hooks request**

The words of a document have no single location in the transcript that Inference hooks (Claude Enterprise only) deliver to a verdict server. To cover every case, gather text from all three possible block types, namely `text`, `attachment`, and `tool_result`:

```python
def block_text(block):
    if block["type"] in ("text", "attachment"):
        return block["text"] or ""
    if block["type"] == "tool_result":
        return block["content"]
    return ""
```

Running a rule over this combined output keeps it from missing a document that came through a different block than expected.